**Finding slow, failing, or popular tools in Claude Code**

To locate performance bottlenecks in Claude Code, follow two measurements in its OpenTelemetry event data: how long API requests take and how long tools take to run. Questions about tools themselves, such as the most frequently used ones, their success rates, their average execution times, and the error patterns for each tool type, are answered by analyzing the tool result events.